The design-playground template, part of the playground skill in the Playground plugin (anthropics/claude-plugins-official), pairs each kind of design decision with a control for the interactive HTML page. Sizes, spacing and radius get a slider, for example border-radius 0–24px. On/off features, such as showing a border or a hover effect, get a toggle. Choosing from a set of options, such as font-family or easing curve, gets a dropdown.